# Runbook entry: the registration script ran twice

**Situation.** A setup script for Enterprise Frontier Safeguards (beta) registers a Google Cloud Storage bucket as customer-owned storage. The first run succeeded, but nobody recorded its output, and the second run failed. The script uses the Python SDK:

```python
client = anthropic.Anthropic()

storage = client.beta.organization.external_storage.create(
    display_name="Support retention",
    provider_config={
        "type": "gcp",
        "project_number": "123456789012",
        "bucket_name": "acme-support-retention",
        "region": "us-east5",
    },
)
print(storage.id, storage.status.type)
```

**First action.** Read `error.details.error_code` in the error response.

**If it is `storage_already_registered`.** Your organization has registered this bucket before, so an External Storage (Anthropic's record of the bucket) exists. Send `GET /v1/organizations/external_storage`, find the record for the bucket, and carry on with its `id`. That `id` has the form `estrg_01SDCCSbTxrXDpWc1phhtcfK`, and later setup steps need it. The lost response was an object of `type` `external_storage`, which showed `status.type` as `pending_configuration` and `setup_template_version` as null at registration.

**If it is one of these codes, the cause lies with the organization:**

- `provider_not_allowed`: customer-owned storage on Google Cloud Storage isn't available for your organization. Contact your Anthropic account team.
- `grant_required`: Anthropic hasn't approved your organization to use customer-owned storage.
- `organization_not_eligible`: Anthropic doesn't offer customer-owned storage to your organization. Read the `message`, which gives the reason or asks you to contact the account team.

**Follow-up.** Have the script store `storage.id` as soon as `create` returns.